`/claude-api` followed by an instruction enlists Claude's help with a move to Claude Opus 5.6. This prompt asks for a report of what would break and tells Claude to leave the code alone:

```text
/claude-api list what breaks moving to claude-opus-5-6. Don’t edit code.
```

This one asks Claude to migrate an existing project:

```text
/claude-api migrate this project to claude-opus-5-6
```

Both name the target by its model ID, `claude-opus-5-6`.